**`/mcp` and `/install-github-app` in background sessions**

`/mcp` or `/install-github-app`, sent to a Claude Code background session, can leave its agent view row showing text like `open this session to manage MCP servers`. Press `Enter` on that row to attach, then type the command again at the session's prompt. Three `/mcp` forms manage a server without attaching when sent from the peek panel, which `Space` opens on a selected row:

```
/mcp reconnect <server>
/mcp enable <server>
/mcp disable <server>
```

Agent view (`claude agents`) is in research preview.